**Decision Guide: Which Setup Fits a Zoom Video SDK App on Linux?**

This guide sorts the options in the `video-sdk/linux` skill of the partner-built Zoom plugin by where the application runs and whether it shows a window.

**The app is a headless bot in Docker or WSL.** Audio can be supplied in one of two ways.

- Through PulseAudio: install it, run `pulseaudio --start`, then add virtual devices with `pactl load-module module-null-sink sink_name=virtual_speaker` and `pactl load-module module-null-source source_name=virtual_mic`. Finish by creating `~/.config/zoomus.conf` with a `[General]` heading and the line `system.audio.type=default`.
- Through code: use `IZoomVideoSDKVirtualAudioSpeaker` and `IZoomVideoSDKVirtualAudioMic`.

**The app needs a graphical interface.** Two quickstart templates are offered, both under github.com/tanchunsiong: `videosdk-linux-qt-quickstart`, which the skill recommends, and `videosdk-linux-gtk-quickstart`.

**Qt was chosen.** Install `qt6-base-dev`, `qt6-tools-dev`, `libasound2-dev` and `cmake`, and export `Qt6_DIR=/usr/lib/x86_64-linux-gnu/cmake/Qt6` before building. The launch command then depends on the display environment:

```bash
# Desktop
./run_qt_demo.sh

# Headless/Server
QT_QPA_PLATFORM=offscreen ./run_qt_demo.sh

# Wayland
QT_QPA_PLATFORM=wayland ./run_qt_demo.sh

# X11 with SSH forwarding
ssh -X user@host
export DISPLAY=:10.0
./run_qt_demo.sh
```

**A native Linux interface is wanted.** The GTK template is built on GTKmm 3.0 and draws video with SDL2 and Cairo. Its feature list also has ALSA audio, device hot-swapping, a chat system, and one panel for self video beside another for remote video. Installing the prerequisites takes one command, and the built program runs from `bin` as `./SkeletonDemo`.

```bash
sudo apt install -y libgtkmm-3.0-dev libsdl2-dev libasound2-dev libcurl4-openssl-dev cmake
```